**Skipping the bootstrap fetch without deleting the URL**

To stop Claude Desktop from fetching configuration from an organization's bootstrap server at launch, there is no need to remove the saved address. A single boolean controls whether the app retrieves and applies settings from the bootstrap config URL, and setting it to `false` skips the request while the URL stays in place. Fetching is the default behavior, since the value starts as `true`. The key is `bootstrapEnabled` (version 1.10628.0 onward), which the app reads from an MDM profile or the local configuration file and ignores in a server response.